`CallNext` is the Anthropic Python SDK type for the next-handler parameter of a synchronous middleware, a function that intercepts requests and responses. It is exported from the top-level `anthropic` package alongside `APIRequest`, which types the outgoing request, and `APIResponse`, which types the return value. The return annotation is `APIResponse[Any]`, and `Any` comes from the standard `typing` module.

```python
from typing import Any

from anthropic import Anthropic, APIRequest, APIResponse, CallNext


def pass_through(request: APIRequest, call_next: CallNext) -> APIResponse[Any]:
    return call_next(request)
```